Samir, an IT administrator, deployed a `managed-settings.json` file to a developer's machine, confirmed that it was on disk, and still saw none of its policies take hold in Claude Code. He spent an hour hunting for a typo.

A quicker check is the `/status` command. Claude Code 2.1.243 (August 25, 2026) added a `Skipped sources` line to it. The line lists managed settings sources, `managed-settings.json` being one example, that are present but not applied because a higher-precedence managed source is active. Samir asks the developer to run `/status` in a session and read that line. If his file appears under `Skipped sources`, another managed source outranks it and is the one in effect, which explains why his deployed policies are not being applied.